Aura Intelligence helps its clients analyze four areas: hiring trends, skills evolution, workforce dynamics and competitor benchmarks. The data behind this analysis is large and multilingual. Anthropic's case study of the company reports that, with Claude in Amazon Bedrock, Aura processes and analyzes over 200 million titles and industry pairings across multiple languages. The titles in question are job titles, which Aura has to interpret across different industries.